An MCP server that starts from one directory but fails from another in Claude Code usually has a path problem. Names like `npx` and `uvx` aren't the culprit, since executables found on your `PATH` work without changes. Look instead for a local script referenced by a relative file path, and replace it with an absolute path in the server's `command` or `args`.